**Q: My Claude Code self-hosted runner quits right after launch, and the file I passed to `--log-file` says nothing about why. Shouldn't the log file have the error?**

Not if the failure is about the base directory, the path set by `--base-dir` (default `/workspace`). The runner has two such startup failures: `cannot create or write to base directory`, and a `[runner:fatal]` message that the base directory check timed out. It prints both to stderr before it opens `--log-file`, so neither reaches that file. Look in the terminal where you started the runner, or in your platform's container logs. Runners before v2.1.225 didn't make this startup check. Self-hosted environments are in public beta on Team and Enterprise plans.